**When the request you built differs from the request Claude receives**

Application code can assemble an unchanged history and still lose reasoning on a Claude model with preserved thinking, such as Claude Sonnet 5.5, where replayed `thinking` blocks stay valid only if the preceding conversation matches. A later component may alter the history, the tool definitions or the system prompt. A recording made before that component would not show its edits. For this reason, the right capture point is the outbound side of any gateway, proxy or model router that carries traffic to the Claude API.